**Q: A colleague says every Claude API app should ping the prompt cache on a timer, no exceptions. True?**

No. That timer is a pre-warm: a `max_tokens: 0` request that writes the shared prefix into the prompt cache before users need it. It is worth doing when the prefix is long and traffic comes in bursts, with quiet spells longer than the cache lives. An entry lasts five minutes by default. For those quiet spells, a one-hour cache is the alternative to running a pre-warm timer.

If your traffic is steady, skip it. Each read refreshes the cache entry, so real requests already keep it warm, and a pre-warm only adds a billed request.